**Our invoice-checking runs on Claude Managed Agents drag on, and the work gets split in odd ways. What do I tell the agent?**

Put both wishes in its system prompt as plain instructions. In Managed Agents (beta), the agent writes the workflow itself, meaning the program that runs many agents in phases, so your wording guides its design. For duration, write "Give the run a one-hour time limit." For the split, adapt this contract-review wording to invoices:

```text
In a run, use one agent per contract. Then have a second agent review every contract, not only the ones where the first agent found something, and look for what the first agent missed. Anything that fails the review gets redone and reviewed again.
```

Workflow runs need the `multiagent_20261001` type, which Amazon Bedrock doesn't offer.